**Callbacks in the linked billing approval flow: what their absence tells you**

The callback is the redirect that brings a person from the approval page back to your app in Claude Platform OAuth linked billing (beta). Its absence tells you very little. The person may have closed the page, the `request_uri` may have passed its 10-minute expiry, or that `request_uri` may have been used before, and your app has no signal that separates these. One response covers all three: make a new pushed authorization request and send the person to approve again.